**Every Monday I copy Claude usage numbers by hand for a report. Which Console pages hold them, and can a script do this instead?**

The Claude Console shows usage at `platform.claude.com/spending/api-usage` and cost at `platform.claude.com/spending/cost`. A script can fetch similar data through the Usage and Cost API, which gives programmatic, granular access to your organization's historical API usage and cost and allows deeper analysis than the Console offers. This request returns a week of daily usage by model:

```bash
curl "https://api.anthropic.com/v1/organizations/usage_report/messages?\
starting_at=2025-01-01T00:00:00Z&\
ending_at=2025-01-08T00:00:00Z&\
group_by[]=model&\
bucket_width=1d" \
  -H "anthropic-version: 2026-10-21" \
  -H "x-api-key: $ANTHROPIC_ADMIN_KEY"
```

The API is legacy, is supported for Claude Console organizations and needs Admin API credentials. For a new integration, use the beta Usage and Cost Analytics API.